An HTTP hook in Claude Code can keep running even though the organization's managed URL list is broken, provided a user, project, or local settings file lists its URL. Likewise, a header variable is still interpolated if one of those files names it. This happens because `allowedHttpHookUrls` and `httpHookAllowedEnvVars` merge across settings files. From v2.1.267, Claude Code treats a wholly invalid managed value for either key as an empty allowlist until it is corrected, and removes only the bad entry when one entry is at fault. Before v2.1.267, an invalid value or entry caused the entire key to be dropped.